The `<use_interesting_fonts>` block of `FRONTEND_AESTHETICS_GUIDE.md`, a prompt guide in Anthropic's archived `riv2025-long-horizon-coding-agent-demo` repository, gives Claude a method for working with type. Its wording is: "Choose one distinctive typeface as the primary voice, and design the app from there." The typeface therefore comes first and the rest of the app's design follows from it. For delivery, the block tells Claude to load fonts using Google Fonts.